Mei's database tools stopped responding inside a Claude Code session that was running in the background. She sent `/mcp` to it from agent view, the research-preview list of background sessions opened with `claude agents`, and the row now reads `open this session to manage MCP servers`.

That text means the command needs the full session. Mei presses `Enter` on the row to attach, then types `/mcp` again at the session's prompt. The same steps apply when `/install-github-app` is sent to a background session and the row shows similar text.

If she only wants to manage one MCP server, she can skip attaching. She presses `Space` on the row to open the peek panel, which has a reply input, and sends one of these:

```text
/mcp reconnect <server>
/mcp enable <server>
/mcp disable <server>
```